A contractor opens a project in a dev container. Claude Code starts normally, yet every command fails with an error about mounting `/proc`.

His company deployed the HIPAA settings example from the anthropics/claude-code repository, whose README describes this case. In a container that lacks the privileges the sandbox needs, such as a dev container, every sandboxed command fails with a `bwrap` error about mounting `/proc` while `sandbox.enableWeakerNestedSandbox` is `false`. No fallback exists, because of this setting:

```
allowUnsandboxedCommands: false
```

Claude Code usually still starts there, so a clean startup proves little; the thing to check is a command.

The fix is to deploy, in those containers, a copy of the settings file with `sandbox.enableWeakerNestedSandbox` set to `true`. The administrator should first read what the weaker mode gives up.